**`headersHelperArgs` and `envHelperArgs` in Claude Desktop**

`headersHelperArgs` and `envHelperArgs` are keys on `managedMcpServers` entries that Claude Desktop v3.6556.1 (2026-10-22) added for third-party deployments. The first supplies arguments to the entry's `headersHelper`, and the second supplies arguments to its `envHelper`. With them, a single helper script can serve several MCP servers. That release also changed the approval prompt for `managedMcpServers` delivered by a bootstrap server: for a remote connector with a helper script, the prompt shows where the helper's output is sent and asks again when the address changes. People who had approved such a connector were asked once more after updating.